Nothing about the runs changes between a 2.8-times and a 3.1-times saving from prompt caching; only one price does. Anthropic priced recorded token counts from Claude Sonnet 5.5 at `high` effort, over 478 SWE-bench Pro coding problems, and divided the uncached cost by the metered cost. The lower ratio uses the model's launch price of $0.20 USD per million tokens, and the higher ratio uses $0.10 USD per million tokens. The price in question is the Claude Platform's cache-read rate, charged for prompt tokens served from the cache.